A sales representative back from a trade show paid for a client dinner out of pocket. He wants to know when he'll be paid back, what his spending limits are, and whether the dinner fit the rules. His company uses Brex, and the Brex integration for Claude, from the Claude marketplace, includes six tools that deal with cards, expenses, limits, policy and reimbursements:

```
get_card_by_id
list_my_cards
list_my_expenses
list_my_limits
get_expense_policy
get_reimbursement_payout_date
```

By name, `get_reimbursement_payout_date` matches his payback question, `list_my_limits` matches the spending question and `get_expense_policy` matches the rules question. `list_my_expenses` and `list_my_cards` relate to his own expenses and cards, and `get_card_by_id` to a single card. These six are part of the integration's ten tools; the other four concern users.